**Does having an API key mean the CLI install can be skipped?**

Only if you never run the command-line examples. An API key settles how you authenticate to the Claude API, but it does not put a command-line tool on your machine. To follow the CLI versions of the examples in the Agent Skills quickstart, install the tool first, for instance with `brew install anthropics/tap/ant` on macOS. A key already exported as `ANTHROPIC_API_KEY` is then picked up automatically, exactly as it is by the Claude SDK. The tool in question is the `ant` CLI.